**Quick reference card: what a budgeted Claude Managed Agents session accepts**

A session budget is a hard cap on a session's list cost, its usage priced at public list rates. "At the cap" below means paused with `stop_reason: budget_reached`.

**Fixed values at creation.** `type` is `"limit"` in every budget. `max_list_cost.currency` is an uppercase ISO-4217 code, and only `USD` works.

**Events at the cap**

| Event | Outcome |
|---|---|
| `user.tool_confirmation`, `user.tool_result`, `user.custom_tool_result` | Accepted as settle events, which resolve work in progress. The session stays paused. |
| `user.interrupt` | Also a settle event. With all threads paused at the cap it is accepted, ignored and absent from the event list. |
| `user.message` or anything else that starts new work | 400 naming the settle events. |

**Budget updates**

| Update | Outcome |
|---|---|
| New cap strictly above consumed list cost, whether higher or lower than the old cap | Accepted. Paused work resumes automatically. |
| New cap equal to or below consumed list cost | 400 `budget.max_list_cost must be greater than the session's consumed list cost`. |
| Removal | Accepted and one-way. Paused work resumes automatically. |

Work out a new cap from the session's reported `usage.list_cost`. The old `max_list_cost` is a poor starting point, because consumption has usually gone a fraction beyond it by the time of the pause.

**Scheduled deployments follow other rules.** A deployment can carry a budget, which is copied onto every session it fires. That deployment budget may be cleared and added again, whereas a session budget can be set only at creation and cannot return once removed.